Claude Duet for Mac installs in three steps: open the downloaded file, drag Claude Duet to Applications, then open it from Applications and sign in. A prompt asking to move the app to Applications means it is running from the download, where it can't update itself. To fix this, click "Quit and show in Finder," drag the app to Applications, and open it again. If the Mac asks for an administrator's password during that move, drag the app to the home folder instead.